**Empty `tool_results` always means Claude is finished, correct?** *That's how I read these lines in Anthropic's Python computer use sample:*

```python
tool_results = process_tool_calls(response)
if not tool_results:
    return messages  # No more tool use; task complete
```

Only when computer use is the sole tool. The sample's `tools` array declares just the `computer_toolset_20260801` toolset, and its `process_tool_calls` helper answers only computer use member calls, the blocks carrying `"toolset_name": "computer"`. The loop treats any turn with no answered calls as complete.

Suppose you also declare `bash_20250124` or `text_editor_20250728` and Claude's turn contains only a bash call. The helper returns nothing, and the loop exits with the work unfinished. Dispatch the bash and text editor `tool_use` blocks in the same pass as the computer use ones.